"Available to install" is one of three options for publishing a Claude Cowork plugin to an organization's private marketplace, the catalog of company-approved plugins that an admin manages. A plugin published this way appears in the company Directory, and people install it if they want it. The other two options, "Installed by default" and "Required," put the plugin in place without anyone choosing to install it.